**Is `marketplace_repo_access_denied` permanent?**

*Saw this in a plugin marketplace validation report. Sounds final. Give up?*

Not necessarily. Despite its name, the Claude Enterprise Plugins API classes it as transient, meaning an identical request might succeed later. The full group of transient report codes is:

- `marketplace_repo_access_denied`
- `marketplace_host_rate_limited`
- `marketplace_host_server_error`
- `marketplace_host_timeout`
- `marketplace_host_unreachable`
- `marketplace_sync_transient_fetch_budget_exhausted`
- `marketplace_validate_network_error`
- `marketplace_validate_deadline_exceeded`

The last one is only usually transient. It appears in `manifest_error_code` when validation didn't complete within 120 seconds. These codes arrive inside the report body, not as HTTP errors, so retry logic has to read the report. Pace the retries, because `validate_repository` and `validate_archive` together allow 10 validations a minute per organization.